A translation bureau's project manager spots an event from two years ago showing that a glossary was uploaded to Claude. "If the event is there, the glossary must be too," she tells the developer, who is asked to add a "restore" button beside each history row.

The Claude Compliance API can't support that button for deleted files. Its Activity Feed (`GET /v1/compliance/activities`) keeps a deleted file's activity records for the 6-year retention window, but the content is gone once the file has been deleted. Requesting such a `claude_file_...` ID returns 404 `not_found_error`.

The developer can show the file's history instead, by passing `claude_file_uploaded` and `claude_file_deleted` to the `activity_types[]` filter. If the glossary was deleted along with its chat, no `claude_file_deleted` record exists, and the chat's `claude_chat_deleted` activity is the one to look for.